**Q: A colleague told me to export audit logs from Data and Privacy, but that page simply isn't in our settings. We run Claude Desktop through a third-party provider, if that matters?**

It does matter. An organization that runs Claude Desktop on a third-party provider (3P) and manages it from the Enterprise Admin Console doesn't have a Data and Privacy page. Your export button is elsewhere:

1. Open Organization settings.
2. Go to the Telemetry & updates page, listed under Desktop 3P.
3. Click "Export logs" under Compliance.

Be aware that the file from this route omits some administrator changes, such as new API keys and saves of the Claude Desktop configuration and permission policies. Audit logs are an Enterprise-only feature.